The quality pass is a check that a shared Claude Cowork skill gets at Miro before it rolls out team-wide, according to Kate Hostetler, the company's Senior Product Marketing Manager. She listed its three questions in a Q&A with Anthropic: "does it cite sources, does it respect data boundaries, does it conflict with another skill?" Hostetler raised the check while explaining how quality and trust stay high as more people across Miro build workflows and connect more tools.